**Cause and effect: four surprises in long conversations with thinking**

Thinking is the reasoning Claude carries out before it answers, returned by the Messages API in thinking blocks. The table pairs things a developer may notice with the mechanism behind each one.

| What you notice | Why it happens | What to reach for |
|---|---|---|
| Input grows faster than the visible chat | Earlier thinking blocks remain in the conversation and count as input | Thinking block clearing, which frees that space |
| Thinking blocks become invalid after a change | The system prompt, the tools or an earlier message was edited, which can invalidate later blocks | The preserved thinking rules, which identify safe edits |
| The answer is cut off | Long thinking spent all of `max_tokens` before the answer started | A higher limit, lower effort, or Resumable Messages (beta) |
| A streamed summary appears late | On Claude Opus 5.6 and Claude Sonnet 5.6, the summary arrives after the reasoning ends | Thinking titles, for a short status line during the wait |

The first two rows are linked. A developer short on context may start trimming old messages by hand, yet altering earlier messages is one of the edits that can break the blocks after them. Thinking block clearing is the feature aimed at the space that old thinking occupies.

For the third row, effort means how readily and how deeply Claude thinks, and Resumable Messages let Claude continue the same reasoning in a further request. The limit's spelling depends on the SDK: `maxTokens` in PHP, `.maxTokens()` in Java, and `MaxTokens` in both C# and Go.